**Exercise with answers: match each support desk's problem to a Claude capability**

Read each situation, name the reason it gives for using Claude in customer support chat, and then check the answer.

**Desk A** is entering several new markets and has budgeted one chatbot and one translation project per language.
*Answer:* This is a need for scalable multilingual support. Claude engages in conversations in over 200 languages, so the separate chatbots and extensive per-language translation processes are not required.

**Desk B** leaves customers waiting while agents look through several reference sources to assemble one reply.
*Answer:* The indicator is a need for quick information synthesis. Human agents might need time to research or consult multiple sources, while Claude can quickly retrieve, process and combine information from vast knowledge bases.

**Desk C** has promised help at any hour and struggles to fill overnight shifts.
*Answer:* A 24/7 availability requirement fits Claude, which provides support at all hours without fatigue. Staffing people for continuous coverage can be costly and challenging.

**Desk D** sees its queue jump during peak periods and recruits extra agents each time.
*Answer:* Rapid scaling is the indicator. Claude can handle sudden increases in query volume with no additional hiring or training.

**Practical step.** Any of these desks can try the approach by following Anthropic's customer support chatbot guide, which automates portions of the support process in Python. What does a developer need in place?
*Answer:* The developer needs Python 3.10 or later, a Claude API key stored in the `ANTHROPIC_API_KEY` environment variable, and the `anthropic`, `streamlit` and `python-dotenv` packages:

```bash
pip install anthropic streamlit python-dotenv
```